`contact_center_operating_hours:read:admin` and `contact_center_operating_hours:write:admin` are the Zoom classic OAuth scopes for contact center operating hours, which take in both business hours and closures. In the Zoom plugin's classic scopes reference in anthropics/knowledge-work-plugins, the read scope covers listing business hours, getting business hours, listing closures and getting a closure set. The write scope covers creating, updating and deleting business hours, and creating, updating and deleting a closure set.